**An unexpected duplicate credential in a Claude Tag Bundle**

A secret can't be restored once you overwrite or delete the credential that holds it, which matters when the Claude Tag API, a beta for Claude Enterprise organizations only, reports a duplicate that you didn't create by resending an add request. Read the existing credential first, using the ID in `error.details.credential_id`, because the secret in it may be another person's. A refused update leaves your own credential on the hosts and paths it had before. The code for this `409` response is `credential_already_exists`.